Kenji, a support lead, runs Claude Desktop on third-party (3P) in a version before 4.23118.0. He signs in to claude.ai from the import wizard, gets his export, and reaches the **Review** step. Only after he clicks **Import** does the wizard say "That doesn't look like a claude.ai export", which puzzles him because he never touched the file.

On versions before 4.23118.0, the message can appear at that point while the export can still be valid. The fix is to have the app download the current Claude CLI binary, the helper program that runs imports and conversations. Kenji closes the wizard, sends any message in a new conversation or task, and waits for Claude's reply. Then he imports again. Because he got the export by signing in, he fetches it again first, since closing the wizard deleted it.